**How an agent's finding re-enters the pipeline**

A diagnosis from an unattended Claude run needs no special path in Claude Academy's AI-native SDLC playbook; it moves through the usual stages as other work does. The agent records what went wrong and the evidence for it, the outcome it proposes, which systems are affected and what questions remain open. It uses the format that a human author would use in Stage 1: Plan, and the resulting document is `intent.md`.